A dashboard, alert or filter that matches only `claude-code` needs a second value, `claude-code-desktop`, to cover Code in Claude Desktop v18.19841.1. That release of 2026-12-01 switched the OpenTelemetry `service.name` to `claude-code-desktop` for cases in which no service name is set. SSH hosts and WSL often fall into that group. The existing match on `claude-code` stays, and the new name is matched alongside it.